An internal integration in Notion is the credential behind the Claude Tag Notion connector. Create the integration in Notion, then share with it the specific pages or databases that Claude should read. Until something is shared with the integration, Claude cannot reach it. Notion publishes its own guide to creating the credential at `https://developers.notion.com/docs/create-a-notion-integration`.